**Q: My understanding is that the expansion work from the employment-legal plugin is saved to a file, so it's still there in my next session. Is that correct?**

That's right. Step 5 of the international-expansion skill, part of the employment-legal plugin in Anthropic's claude-for-legal repository, tells Claude to write a new YAML tracker file at this path:

```
~/.claude/plugins/config/claude-for-legal/employment-legal/expansion-[country-slug].yaml
```

The `[country-slug]` placeholder is the country name in lowercase-hyphenated form. The file holds all open items identified in Steps 2-4 of the workflow, the steps that cover the EOR (employer of record) vs. entity framing, the cross-functional questions, and the outside-counsel briefing request. It persists across sessions, which fits the skill's stated purpose of creating a tracker that keeps the project moving from one session to the next.